Version 2.1 of the Contributor Covenant is the basis for the conduct rules in Anthropic's K-12 teacher skills project. The project adapted that version for its own use and credits it by name and version number. The resulting document, which sets the behavior expected of participants and the consequences of violations, is the Code of Conduct of the GitHub repository anthropics/k12-teacher-skills.